**Q: Where in the Claude API reference are the refusal objects for Managed Agents defined? I found `refusal_stop_details` under `messages`. Is that the one?**

That entry is the one for `messages`. For Claude Managed Agents, look under `beta/sessions/events` in the API reference, where two shapes cover refusals:

- `beta_managed_agents_session_refusal`
- `beta_managed_agents_session_refusal_stop_details`

Use those two names when you search the reference for the fields of a refusal in a session. They sit with session events because an event is what reports the refusal: the refused turn ends, the session goes idle, and `session.status_idle` tells you so. To detect it, check whether `stop_reason.type` or `stop_details.type` is `refusal`, as either can be the only sign.